When an agent refuses to start, Viktor's support dashboard shows only "launch failed", and he wants to tell each user what to fix. The Claude Agent SDK for TypeScript reports the cause in `startup_failure_reason`, and two releases added values to it.

Version 0.3.331 added `sideload_flags_disabled`, for a start that managed `disableSideloadFlags` refuses over a flag or launch option.

Version 0.3.334 added three more:

- `resume_target_not_found`, for the result that Claude Code writes when `--resume` finds no conversation to load.
- `consumer_terms_review_in_terminal` and `consumer_terms_accept_on_web`, for a start that ends because the updated Consumer Terms wait for an answer.

Viktor maps each value to its own message, so a missing conversation, an administrator's restriction and unanswered terms look different on screen.